# Where Claude Desktop on 3P sends data

Claude Desktop on third-party (3P) is the Claude desktop app configured with an inference provider, the service whose endpoint answers model requests. With Google Cloud's Agent Platform, Amazon Bedrock, or Microsoft Foundry as that provider, the configured inference endpoint is the only place the app sends conversation content. What happens to the content at the endpoint depends on the provider, and on Microsoft Foundry it still reaches Anthropic-operated infrastructure.

Separately from conversations, the app contacts Anthropic by default in four ways:

- It sends a small amount of operational telemetry, made up of crash reports and product analytics, which Anthropic uses to diagnose issues and improve the product.
- It checks for updates.
- It fetches the published model catalog.
- In Code sessions, Claude Code checks each domain that it fetches with Anthropic.

Administrators can turn these off in managed configuration. The exceptions are `apt` updates on Linux and, for organizations that use the Enterprise Admin Console, the model catalog.

A further path is a download. In a deployment on Google Cloud's Agent Platform or Amazon Bedrock that doesn't use the Enterprise Admin Console, devices download the workspace and the Claude CLI from Anthropic. A device that was set up with the offline installer has no need for this download.

One path points at the organization itself. The app can send an OpenTelemetry export to a collector that the organization runs, which lets it keep its own audit trail. Unlike the default connections to Anthropic, the export stays off until the organization sets it up.

This list isn't complete. Sign-in, artifact previews, MCP App widgets, optional features, and third-party hosts involve connections as well.